A graduate student wants Claude to polish her thesis chapter but is protective of her voice. She would like to judge each wording change individually, the way she handles her advisor's suggestions, keeping some and discarding others.

Claude for Google Workspace supports this in Google Docs. The extension adds a Claude sidebar and is in beta for Pro, Max, Ultra, Team, and Enterprise plans. In a Docs file, she can prompt Claude to propose text changes as cards, which she accepts or rejects one at a time, similar to suggestions.

She opens the chapter, goes to Extensions > Claude > "Open Claude," selects the passage she wants reviewed, and asks for that format explicitly: "Tighten this passage, and propose the changes as cards I can accept or reject." She then goes through the cards in turn.